**Making the result of an edited history predictable**

After an earlier message, the tool list or the system prompt changes, later thinking blocks in a Claude Fable 5.1 conversation fail the Claude API's prefix check, and a 400 error may or may not follow. A test suite might want every such request refused, while another setup wants the bad blocks discarded. Refusal with a 400 comes from the value `"error"`, and discarding comes from `"drop_block"`. Either value is assigned to `thinking.block_binding.prefix_mismatch_behavior`, a setting available only when the `thinking-binding-controls-2026-08-01` beta header is sent.